**No developer is free this week. Can accounting's list of codes still get into our project tag key?**

Yes, through a file import. An organization owner in Claude Enterprise can import a CSV file from the tags page in claude.ai, `https://claude.ai/admin-settings/tags`, under **Organization settings**. That adds many values at once to a tag key, the category you report on such as `cost_code`, which claude.ai calls a tag.

The alternative is the beta Admin API, where each request adds a single value, so a long list means many requests.

Review the file before the owner uploads it. Tag key names and values are visible to everyone in your organization, so remove anything sensitive from the list first.